An engineer at a game studio is writing the program that runs an agent's build jobs on the studio's own hardware. Her design notes contain two assumptions: the program will log in with an environment key, and the agent will save notes between sessions in a memory store. The studio uses Claude Models on Google Cloud (Anthropic managed).

The feature is self-hosted sandboxes, in beta on this Anthropic-operated platform, and her program is its worker. Both assumptions need changing. On Claude Models on Google Cloud (Anthropic managed), a self-hosted sandbox worker authenticates with Google Cloud credentials, and an environment key is not the mechanism. Its sessions also can't use memory stores.

She should wire Google Cloud credentials into the worker, which is written against the Environments Work endpoints, and remove memory stores from the design for these sessions.